# Annotated listing: inline image data from download to reply

The Python program below sends a JPEG to `claude-opus-5-6` through Claude's Messages API, with the picture embedded in the request body.

```python
import anthropic
import base64
import httpx2

image_url = "https://platform.claude.com/docs/images/vision-example.jpg"
raw = httpx2.get(image_url).content                   # A
text = base64.standard_b64encode(raw).decode("utf-8")  # B

message = anthropic.Anthropic().messages.create(      # C
    model="claude-opus-5-6",
    max_tokens=1024,
    messages=[{"role": "user", "content": [
        {"type": "image", "source": {                 # D
            "type": "base64",
            "media_type": "image/jpeg",
            "data": text,
        }},
        {"type": "text", "text": "What is in the above image?"},
    ]}],
)
print(message)                                        # E
```

**A.** The `httpx2` call downloads the file, and `.content` yields its bytes.

**B.** `standard_b64encode` from the `base64` module encodes those bytes, and the UTF-8 decode converts the outcome into a string.

**C.** There is exactly one call. Anthropic's published sample follows its base64 request with a second, separate request for the same picture using the `url` source type. Application code should keep only one of the two.

**D.** An inline `source` consists of three entries. `type` selects base64 delivery, `media_type` states the format (`image/jpeg`, matching the .jpg file), and `data` carries the string from line B.

**E.** Nothing about the printed object's layout is specific to images. As with a text-only request, it is a `message` whose role is `assistant` and whose `content` includes a `text` block with the answer. The published sample reply describes a sunset landscape drawn in a flat-design style, ends with `stop_reason` `end_turn`, and shows this usage for one picture and one brief question:

```json
"usage": {
  "input_tokens": 1030,
  "output_tokens": 350
}
```